A data analyst at a fabrication plant finds the planned time for a milling step written in minutes and the booked time for the same step written in hours. He expects the merge to convert one so the column is consistent.

The data-consolidate skill in Anthropic's Claude for Manufacturing plugin leaves both as they are. Where a routing and the operation actuals for the same part and operation carry different time units, it flags both rows and names both units. The dataset holds each value as its originating system wrote it.

Minutes to hours is an exact factor, and it is still not applied to the dataset. The flag exists so that a person sees two units, and, in the skill's words, "a silently harmonized column hides that the sources disagreed."